The "Privacy and legal" collection in the Claude Help Center includes two articles about reporting intellectual property and content problems. "I think a user is infringing my copyright or other intellectual property. How do I report it?" explains how to report possible infringement by a user. "Reporting, Blocking, and Removing Content from Claude" explains how to report content, block it, and remove it.